**License of the Anthropic SDK for Python**

The Anthropic SDK for Python is licensed under the Apache License, Version 2.0, with the details in the `LICENSE` file. The project changed to this license from the MIT License, and two things keep the older terms. Versions released before the change remain under the MIT License, and so do third-party contributions merged before it. The MIT terms are in the `LICENSE-MIT` file.